Delete, applied to a vault or a credential in Claude Managed Agents (beta), is a hard delete: the record is not retained afterward. A vault is the set of third-party credentials tied to one end user. Archive is the alternative operation, which purges secrets without removing the record. Use archive instead of delete if you need an audit trail.